`tool_use_id` accepts an ID taken from an idle event's `stop_reason.event_ids` in Claude Managed Agents (beta). With the Python SDK, this loop goes inside the event loop of a tool confirmation handler, where `stop` is the stop reason, and allows every listed call:

```python
for event_id in stop.event_ids:
    client.beta.sessions.events.send(
        session.id,
        events=[
            {
                "type": "user.tool_confirmation",
                "tool_use_id": event_id,
                "result": "allow",
            }
        ],
    )
```

Restrict it to sessions that have no custom tools and don't run in a self-hosted sandbox. A confirmation can also return a 400 error if the call's own event hasn't arrived yet.